**Q: We use Bing Webmaster Tools and Yandex Metrica as well as Google's products. I've heard the Windsor.ai for Web Analytics plugin for Claude isn't Google-only. Right?**

That's right. The plugin's Claude marketplace listing says Windsor.ai for Web Analytics works with GA4 (Google Analytics 4), Search Console, Google Business Profile, Microsoft Clarity, Bing Webmaster Tools, Yandex Metrica and PageSpeed. Both of your tools are on that list, and so is Microsoft Clarity. Inside the plugin, Bing Webmaster Tools search performance is read by the seo-tools skill, and Yandex Metrica and Microsoft Clarity data are read by the product-analytics skill.